Untrained employees may open Claude Cowork and use it exactly as they use Chat, seeing no difference between the two. What they need to practice is delegating: laying out a task for Claude, handing over the relevant context and tools, and returning later to completed work such as a document or research memo. Developing that skill across an organization is the purpose of the enablement program in a Claude Cowork rollout.